**I exported a test key for the thinking probe, but my shell profile also sets an auth token. Which one goes over the wire?**

The token does. `drop_block_probe.py`, the script that checks whether the Claude API drops earlier thinking blocks on preserved-thinking models such as Claude Fable 5.2, reads two environment variables for its `/v1/messages` requests. `ANTHROPIC_API_KEY` is sent in the `x-api-key` header, and `ANTHROPIC_AUTH_TOKEN` is sent as a bearer token. When both are set, only the token is sent, so your test key would never be used. Clear the token before the run:

```text
unset ANTHROPIC_AUTH_TOKEN
export ANTHROPIC_API_KEY=<your test key>
```

Either credential works alone, and the probe talks only to the first-party API.